Rafael, a finance analyst, has pasted his long checklist for validating spreadsheet models into Claude's custom instructions, the general preferences that apply to everything Claude does for him. The checklist now crowds out his short preferences and sits over unrelated requests such as emails.

The checklist belongs in a Claude skill. Skills differ from custom instructions in two ways. They are specific to certain types of work and activate only when relevant. They can also hold far more detail, including extensive instructions, complete reference libraries and detailed frameworks.

A rule such as "When creating financial models, use this validation framework" applies only to financial modeling, so Rafael moves it and the full framework into a skill, leaving general preferences in custom instructions. Skills are available on Free, Pro, Max, Ultra, Team and Enterprise plans when Code execution and file creation is on.